**How to find the Code w/ Claude recording on prompts and migration**

A developer who looks after production prompts, meaning prompts that run in a live system, may want the Code w/ Claude session that dealt with carrying them through a migration. The recording is listed on claude.com, and three steps lead to it.

1. Start from the session path. The page sits under `claude.com/code-with-claude/session/`.
2. Add the page name, which is `sf-the-prompting-playbook`. The full address is then `https://claude.com/code-with-claude/session/sf-the-prompting-playbook`.
3. Check the topic line. The correct page reads "How to build and maintain production prompts through model and architecture migration."

The page name and the topic line use different words, so it helps to remember both. The address contains "prompting-playbook", while the line on the page speaks of production prompts and of two kinds of migration, model and architecture.

For a citation, the event is Code w/ Claude 2026 San Francisco, where the session was recorded. The page describes the recorded material as "keynotes, demos, and conversations with the teams behind Claude" and says that it is "ready to replay."